The Compliance API is the prerequisite for reading `anthropic_access` events, the Access Transparency records of someone at Anthropic viewing your data. It must be on. On Claude Platform you also need a key with permission to read the Activity Feed, and either of two kinds works: a Compliance Access Key or an Admin API key. Claude Platform on AWS is the exception, since it signs requests with AWS credentials instead of using such a key.